Printing every connected Slack workspace with both of its IDs takes one Python loop and no paging logic. Although the raw response splits into a `data` array of workspaces and a `next_page` field, the SDK requests further pages during iteration:

```python
client = anthropic.Anthropic()
workspaces = client.beta.organization.claude_tag.slack_workspaces.list()
for workspace in workspaces:
    print(f"{workspace.id}: {workspace.slack.workspace_id}")
```

Each line shows the API's ID followed by Slack's. The method at work is `slack_workspaces.list()` from the Claude Tag API, the Claude Enterprise-only beta for managing Claude in Slack.